**Q: I'm trying to explain to my team how Code with Claude and Extended differ. How does Anthropic itself put it?**

Anthropic sums up its two developer events in a pair of lines: "Code with Claude is where you hear what's new. Extended is where you see it in the wild." The programs reflect that split. Code with Claude offers hands-on workshops, live demos of new capabilities, and conversations with the teams behind Claude. Extended, the second event, is just for independent developers and early-stage founders, and it features founder stories, builder deep-dives, and laptops-open workshops from Anthropic's Applied AI team.